**Q: I'm new to Claude. What are plugins, and what happens if Claude recommends one for a service where I have no account?**

Plugins connect Claude to apps and tools. While you're chatting, Claude can suggest a relevant plugin at the moment you need it. If you want to cite sources, for example, it might suggest a research database. The catch for new users is that they often need an account with that product before they can use the plugin. Sign in with Claude, which Anthropic released in beta on December 16, 2026, addresses that step: on supported plugins, you can use your Claude account to create the new account, so adding the plugin is easier and you have fewer logins to manage.